**One type covering all 17 computer action blocks**

Seventeen different block types represent calls to the computer toolset in the Claude beta Messages API, one per action. Keyboard actions among them are `key`, `hold_key` and `type`. Pointer actions include `cursor_position`, `mouse_move`, `left_mouse_down`, `left_mouse_up` and `left_click_drag`, and the clicks are `left_click`, `right_click`, `middle_click`, `double_click` and `triple_click`. Each has its own type, such as `BetaComputerTypeToolUseBlock` for `type` or `BetaComputerDoubleClickToolUseBlock` for `double_click`. The union that stands for any one of these action-specific blocks is called `BetaComputerToolUseBlock`.